Verification goes more smoothly when each legal point in a summary shows where it came from. Attribution of that kind also underpins a summary's credibility and its compliance with legal standards. For summaries written by Claude, the way to obtain it is through prompting: tell Claude that every referenced legal point should carry an accurate citation, so the reviewing professional has something to check against.